Claude Tag settings can come from different settings levels, such as a Slack workspace or a Slack channel. To find out which level supplies `enabled`, `environment_id`, `guest_policy`, `instructions`, `model` or `reply_mode` for a workspace managed in Terraform, read the nested attribute with the same name. These nested attributes cannot be set in configuration, and together they make up `sources` on the `anthropic_beta_claude_tag_slack_workspace` resource of the Anthropic Terraform provider.